**Can I put all of my identity provider's OAuth endpoints, login page included, on the MCP tunnel hostname for Claude Enterprise?**

No, the login page has to stay off it. Two different callers take part in a sign-in, and they need different reachability.

The member's browser calls the authorization endpoint. Tunnel hostnames, such as `https://auth.abc123.tunnel.anthropic.com`, accept connections from Claude alone, so a browser can't load one. The authorization endpoint therefore has to be public, or on a corporate network that the member's device is connected to.

Claude makes the remaining calls: it fetches the metadata, calls the token endpoint, and calls the dynamic client registration endpoint if one is used. Each of those must be either public or on a tunnel hostname.